**Q: Claude has gone completely quiet in our Slack. No emoji reaction, no reply, in any channel or DM. I checked with the other admins and nobody touched anything. What happened?**

The likely cause is that the Claude app lost its authorization for your workspace. Slack can revoke that authorization without any admin doing anything and with no change on the Claude side, which explains why nobody remembers changing a setting. The pattern that points to it is total silence from Claude Tag, Claude's Slack app: mentions get neither a reaction nor a reply anywhere in the workspace. A Slack workspace admin restores it by reinstalling the Claude app over the existing install. Don't uninstall first, because that deletes the workspace's Claude data.